**Q: We're an in-house team. Am I right that the corporate-legal board-minutes skill won't ask us about matters by default?**

Yes, that is right. The board-minutes skill in Anthropic's claude-for-legal repository tells Claude to check `## Matter workspaces` in the practice-level CLAUDE.md. When `Enabled` is `✗`, which is the default for in-house users, the skill uses practice-level context only and the matter machinery stays invisible. The question appears only if matter workspaces are enabled and no matter is active. In that case Claude asks which matter the work is for, and you can either say `practice-level` or switch to a matter with this command:

```
/corporate-legal:matter-workspace switch <slug>
```